**Automatic registration of MCP tools in Spring AI**

Tools offered over the Model Context Protocol (MCP) become Spring AI tools automatically in a Java application that uses the Spring AI MCP client starter. All of them are registered, and nothing has to be switched on first, because the behavior is active by default. Spring AI calls it the tool callback mechanism, and this property controls it:

```properties
spring.ai.mcp.client.toolcallback.enabled=true
```